**Am I right that claude-for-manufacturing keeps a separate bid record for every supplier response, even a messy one?**

Yes. The plugin's supplier-bid contract calls for one supplier bid record per supplier response, written when the `supplier-quote-request` skill ingests the bid. The record mirrors the mandated response format that the request package asked suppliers to follow, which is defined in that skill's `reference/bid-comparability.md`. Because the record has the same shape as the requested format, a conforming bid fills every field. A bid that ignored the format, called off-format, still gets its record, and that record shows exactly where the bid fell short.